**Q: Shell snippet wanted: use the full eval report builder when it's there, lite when it isn't. Claude API skill.**

Run this from your project:

```bash
R="<base directory>/shared/evals/report"
B="$R/build-report.mjs"; [ -f "$B" ] || B="$R/build-report-lite.mjs"
node "$B" .claude/hillclimb/<flow>/
```

Replace `<base directory>` with the "Base directory for this skill" shown when the Claude API skill loaded, and `<flow>` with your eval's flow directory name. The `[ -f "$B" ]` test keeps the full `build-report.mjs` if the file exists and switches to `build-report-lite.mjs` if it doesn't. Substitute `bun` for `node` when that is the runtime on PATH.

Spell out the base directory rather than using `cd` to enter it. The argument `.claude/hillclimb/<flow>/` is relative to your project, so it would point at the wrong place from inside the skill directory.